**The matter-close skill: ending a matter while keeping its record**

Anthropic's claude-for-legal GitHub repository includes a litigation-legal plugin for in-house counsel who manage a portfolio of litigation matters. One of its skills, invoked as `/matter-close`, handles the end of a matter. It captures the outcome, the final exposure and the lessons, then archives the matter out of the active portfolio without deleting the record. The skill requires one argument, the slug, which is the identifier of the matter in the log and the name of its folder.

The skill is intended for moments when a user wants to close a matter, says that a matter "is done", or needs to record a settlement, dismissal, judgment, withdrawal or consolidation.

Its stated rationale is that a matter's outcome is "the single most valuable data point the portfolio generates", because the outcome calibrates the risk framework applied to future matters. Closing therefore captures the result in a structured way, so that the record stays useful and is more than an archive.

Two design choices follow that rationale. The first concerns retention. The matter's row in `_log.yaml`, the matter log, is marked `status: closed` and gains `closed`, `outcome` and `final_cost` fields, with `last_updated` set to today. Every existing field is retained and the row is never deleted. The matter's folder also stays on disk, and `/portfolio-status` leaves the closed matter out of its active rollups.

The second concerns candor. The skill asks for two or three sentences of lessons: what the team got right, what it misjudged, and anything intake should have flagged earlier. Future counsel will reread this part, so the skill asks for honesty, saying that "Misjudged likelihood — plaintiff firm was more aggressive than expected" is worth more than "resolved favorably."